Different context-management jobs on the Claude API map to different structs in the Anthropic Go SDK, all of them beta. For compaction, the struct is `BetaCompact20260112EditParam`, paired with `compact-2026-01-12`. For removing old tool results, it is `BetaClearToolUses20250919EditParam`. Another available edit type is `BetaClearThinking20251015EditParam`; it and the tool-result edit share the `context-management-2025-06-27` beta. Whichever edit a request uses, it is listed in the `Edits` slice of `anthropic.BetaContextManagementConfigParam`.

```go
ContextManagement: anthropic.BetaContextManagementConfigParam{
    Edits: []anthropic.BetaContextManagementConfigEditUnionParam{
        {OfClearToolUses20250919: &anthropic.BetaClearToolUses20250919EditParam{ /* ... */ }},
    },
},
```